**Q: Is there a rule for pairing models with the advisor tool? My Claude Fable 5.2 request names Claude Fable 5.1 as the advisor, and it gets rejected.**

There is, and that pairing breaks it. With the advisor tool, which is in beta, the executor is the model your request runs on and the advisor is the model it consults. The advisor must be at least as capable as the executor. When the executor is Claude Fable 5.2 or Claude Mythos 5.2, only two advisors are accepted: Claude Fable 5.2 and Claude Mythos 5.2. Anything else returns a 400 `invalid_request_error`, and that includes both Claude Fable 5.1 and Claude Mythos 5.1. Set the `model` in the advisor tool definition to `claude-fable-5-2` or `claude-mythos-5-2`.